**Q: I'm about to write a router that reads each user message and tells Claude which Agent Skill to run. Is that needed on the Claude API?**

You don't need it for triggering a Skill. Once Skills (folders of instructions, scripts and resources) are listed in the `container` parameter of a Messages API request with the code execution tool, the choice is Claude's. The system prompt gives Claude each listed Skill's metadata, meaning its name and description. When a Skill is relevant to the request, Claude loads and uses it automatically, and it reads the full instructions only at the point they are needed.

Your code still decides which Skills go in the list. Leave out the ones a task won't use, since including unused Skills impacts performance.